As a user edited a table, a suggestion to add relevant columns or expand certain points might come from Claude 3 Haiku, which supplied contextual suggestions and low-latency responses for dynamic interface updates. Deciding the initial cards and visual elements for a new project fell to Claude 3.5 Sonnet, the model that also interpreted user input, chose how to respond, manipulated workspace items and produced new content. This division of tasks describes the architecture of Cove, a visual workspace for collaborating with AI.